# A newly allowed domain is still blocked in Cowork

Midway through a Claude Cowork task, a data analyst named Bea finds that her code can't reach a site she needs. Her owner adds the domain to the organization's allowlist within minutes, yet retrying in the same conversation fails again. They are on an Enterprise plan with Chat and Cowork as separate options.

Nothing is broken. On Team and Enterprise plans, Cowork applies network settings when a new session is created. Changing the network access mode or adding domains to the allowlist during an active conversation doesn't take effect in that session, however many times Bea retries.

The fix is to start a new conversation, which applies the updated settings. The owner can confirm the change itself in **Organization settings > Capabilities** under **Code execution**, where network access settings live.